To see cache writes separated by lifetime in Claude Code telemetry, look for `cache_creation_5m_tokens` and `cache_creation_1h_tokens`, which version 2.1.300 put on the OpenTelemetry `api_request` event. For traces, that release also attached GenAI semantic-convention attributes to spans, including these:

```
gen_ai.provider.name
gen_ai.conversation.id
gen_ai.tool.name
error.type
```

Both additions are part of the OpenTelemetry changes shipped in Claude Code 2.1.300.